An organization that wants to switch its Compliance API on or off through the Claude API does so by changing its Compliance Settings. The change is a POST request to the path `/v1/organizations/compliance_settings`, with the desired `state` (`enabled` or `disabled`) in the body. This operation is named Update Compliance Settings, and Anthropic groups it among the beta endpoints of the API reference.